At a ski resort, the guest chatbot picks its beta headers from a feature-flag service on every call. Now and then a flag flips between a refusal and the retry on a second model, and that retry loses its discount.

The discount is fallback credit, a Claude API beta whose token redeems only when the retry matches the refused request. Betas count: both requests send the same ones, and a change of model is no excuse to add or drop any. A differing beta, message, or must-match field gives the reason `body_mismatch`. The chatbot should save the beta list with the original request and replay it. After a mismatch, restoring what differs, or leaving out the assistant message that was added, still redeems within 5 minutes. The `server-side-fallback` and `fallback-credit` betas may differ between the two requests, yet the retry needs one of them.